# Worked example: a refactor in VS Code with Claude Code 2.1.336

A developer has a large TypeScript repository open in VS Code and uses the Claude Code extension's new look, the newer of its two interface designs. She asks Claude to rename a helper function in a git worktree, which is a separate working copy of the repository. Four improvements from Claude Code 2.1.336 (December 3, 2026) shape the session.

**Finding the files.** Glob, the tool that matches files by path pattern, runs with this pattern:

```text
src/**/*.ts
```

Because the pattern names the folder `src`, only `src` is searched. The release made that change to speed up Glob in large repositories.

**Reading the results.** Grep, which searches file contents, then locates the callers. In the new look, 2.1.336 improved both Grep and Glob rows: found files opened as links under the row, and each count said what it counted. She clicks a link to inspect one caller.

**Reviewing the edit.** Once the edit is finished, she chooses Open diff. The release changed Open diff in the new look to show a finished edit in the diff editor with the whole file. When she reopens the chat from the session list the next day, further edits open in a diff tab, a behavior that 2.1.336 restored for cases where there is room beside the chat.

**Cleaning up.** She asks for the worktree to be removed. The release improved the extension's permission prompts to warn before a worktree removal discards work, so she sees the warning and declines until the changes are saved.